**Claude Fable 5.2 delegates way more than I need. What belongs in the subagent tool's description to rein it in?**

Cover three things in the new description:

* What starting a subagent adds to the cost of a session.
* When delegation is worth it and when it isn't.
* How to brief a subagent that the model starts.

If Claude Fable 5.2 delegates too much, give more detail about what a subagent costs in your harness, then test the change. In Anthropic's testing at `high` effort, a longer description focused on that cost roughly halved the number of subagents compared with a shorter version. Adapt the wording to your requirements, including the conditions under which it tells the model to delegate.